Rosalind had just been made head of engineering at a startup whose team was about to multiply in size. She wanted to hear from a company that had already gone through that jump with an AI coding tool in daily use, and she wanted it broken down stage by stage, since the problems of a tiny team differ from those of a large one.

A session from Code w/ Claude 2026 fits that need. Its title is "From one person to 80: Scaling a hypergrowth engineering org with Claude Code," and it tells how Base44 scaled its engineering organization with Claude Code. The session description says the talk "goes deep on the patterns at each phase" of that growth. A recording of the session is offered on its page at claude.com, so Rosalind can watch it without having attended.